The six-step Okta path for Claude API Workload Identity Federation prepares a service app to obtain tokens that Anthropic can accept:

1. Create an **API Services** app integration.
2. Configure client authentication.
3. Set the audience.
4. Grant a scope.
5. Create an access policy.
6. Optionally, add custom claims.

The exact navigation varies with the Okta org configuration and the admin console version. This path is one common way to configure Okta, and the company's guidance and security practices should govern the actual setup.